**`set_changed_at` on setup activities**

In the Claude Compliance API feed (`GET /v1/compliance/activities`), the `parent_organization_centralized_management_setup_updated` activity records changes to a parent organization's Centralized Management setup. Its `set_changed_at` field is an optional date-time string that may be null. It tells when the proposed administrators last changed as of that event. Events that share the same value belong to the same version of the proposed administrators.